**Q: We hold both Legacy ZDR and a BAA. Instead of using the portal, could our account team just mark our org as PHI-free so EFS works there?**

Going through the account team doesn't change the rule. A company that has Legacy Zero Data Retention (ZDR) together with a Business Associate Agreement (BAA) with Anthropic should not confirm that its current organization is free of protected health information (PHI), neither in the Verification Portal nor by way of its account team. To offer Enterprise Frontier Safeguards (EFS) to customers on Claude Platform, use EFS in a new organization. This instruction applies when your company has both arrangements.